# Model Generation and Schemas in Server-Side Fallback

For requests that carry a schema, through structured outputs or strict tool use, the line between "Claude 5.5 or earlier" and "later than Claude 5.5" decides much of what server-side fallback does. Server-side fallback is the Claude API beta (`server-side-fallback-2026-07-01`) that retries a refused request on another model, chosen through the `fallbacks` parameter.

**Starting from Claude 5.5 or earlier, with a schema**

| Configuration | Result |
| --- | --- |
| `fallbacks: "default"` | Models later than Claude 5.5 are skipped, and the refusal can stand |
| A later model is listed in `fallbacks` | It can be reached; its own rules govern the attempt, which in rare cases stops with `schema_enforcement_failed` |
| A later model is listed, and the request has a strict server tool other than code execution | 400 error |

**Whenever the requested model or a fallback model is later than Claude 5.5**

The caller can receive a refusal with no further attempt:

| Situation | Non-streaming | Streaming |
| --- | --- | --- |
| Refusal after output that didn't match the schema | Applies | Applies |
| Schema can't be enforced on the fallback model | Applies | Applies |
| Refusal cuts off a strict tool call | Doesn't apply | Applies |
| Text already delivered, JSON output format set | Doesn't apply | Applies |

The second row surfaces later than the 400 above. The API accepts a request whose schema suits the requested model but can't be enforced on the fallback model, so successful submission proves nothing about the fallback. Two causes are a keyword that isn't part of JSON Schema and a request that exceeds the fallback model's schema limits. Those limits are stricter on Claude 5.5 and earlier models.